A software architect is convinced that a patent cited against his caching method should never have been granted, because the idea seems obvious to him. He hopes a patent check will agree and let him ignore it.

The `/ip-legal:fto-triage` skill, from the ip-legal plugin in Anthropic's claude-for-legal repository, does not adjudicate patent validity. It may note known PTAB proceedings involving the patent, but it does not opine on novelty, obviousness, § 112, § 101, or enablement. The architect's view that the idea is obvious therefore gets no ruling from the triage. Whether a claim has been the subject of an IPR or reexamination, and what the PTAB said about scope or validity, appears instead among the skill's example open questions that a real freedom-to-operate study would answer.